# Linked Cloud Accounts on Claude Platform

Anthropic runs programs that give approved organizations more access to Claude, and the Cyber Verification Program is one of them. Approval belongs to an organization, but many teams call Claude from a cloud provider. When a security team approved for the Cyber Verification Program calls Claude from an AWS account, Anthropic can't tell on its own that the account belongs to the approved organization.

A linked cloud account closes that gap. It is an AWS account, a Google Cloud project, or an Azure subscription that an organization has proved it administers, so that the organization's programs can apply there.

The proof has three parts. First, the organization enters the account's ID in the Verification Portal, the place where organizations request Anthropic's programs. Next, an admin of the cloud account runs a short setup inside that cloud. Finally, the portal checks the result, and the account shows as Linked. The link counts as evidence of ownership because nobody except an administrator of the account can run the setup.

As part of the setup, the organization grants verification access. This gives Anthropic read access whose scope differs from one cloud to another, and the organization can remove it later.

Linking and approval are separate matters. The link establishes whose account it is, while each program still requires its own approval, and some programs also have access levels that are turned on account by account. Programs that the organization already holds approval for can begin to apply once an account is linked, so only the accounts that should have those programs belong on the list.